**`quota_auto_resume_stale` (Claude Code `Notification` hook matcher)**

`quota_auto_resume_stale` signals that a claude.ai usage limit reset while your computer was asleep for more than about 30 minutes. In that situation Claude Code doesn't continue the paused task on its own; it waits for you to press `Enter`. When the sleep was shorter, Claude Code continues and fires `quota_auto_resume_fired` rather than this one. The matcher, set on a `Notification` hook (a shell command run on notifications), requires Claude Code v2.1.234 or later.